**Q: Our tunnel's page in claude.ai shows "Beta token". Can I just follow the Claude Enterprise MCP tunnel renewal procedures as they are?**

Not yet. That label marks a research preview tunnel. Any one of three signs on the tunnel's page identifies the type: a **Beta** badge, a **Beta token**, or the absence of a **Connect tokens** section.

For a tunnel like this, read the guidance on upgrading from research preview first, and turn to expiry tracking and renewal after that. The only thing that ranks higher is a leaked credential. If a token or other tunnel credential has leaked, respond to the leak before anything else, research preview or not.